**Q: I build document pipelines. How does EvenUp's AI Drafts keep a long demand from contradicting itself on the facts?**

AI Drafts, EvenUp's Claude-supported drafting product for personal injury firms, fixes the facts before any writing happens. Each document is first sorted by type, such as billing statement, clinical note or intake form, so the system asks a page only what it can actually answer. Every fact keeps a citation to its source page, duplicates are merged, and the whole record is settled once before drafting starts. EvenUp orders the work this way because nothing downstream would catch two parts of the system disagreeing about the same fact. One contradiction is enough for an adjuster to discount the entire demand.